**Planning memo: budget and schedule for summarizing an article archive with Claude**

*Job.* A publisher has 180,000 archived articles and wants a short summary of each. No reader is waiting on any single summary.

*Choice of API.* Work with no need for an immediate answer suits the Message Batches API. It runs Messages API requests asynchronously, and the bill for all token usage comes to 50% of standard prices. Whatever the archive's tokens would cost at standard rates, budget half of that.

*How many batches.* A single batch is limited to 100,000 requests or 256 MB. The request count alone forces at least two batches, for example 90,000 articles each. Size has to be checked separately: 256 MB spread over 90,000 requests is under 3 KB apiece, and full articles may well be longer, in which case the archive needs more, smaller batches.

*Schedule.* Expect most batches to complete within 1 hour, and plan around the 24-hour maximum when promising a delivery date.

*Collection deadline.* Results stay retrievable for 29 days from the batch's creation. Record each creation date, and copy summaries into the publisher's database before that window closes.

*Engineering surface.* The endpoint is `POST /v1/messages/batches`. The team's TypeScript code reaches the API through the SDK client:

```typescript
import Anthropic from "@anthropic-ai/sdk";

const client = new Anthropic();
```

Four methods under `client.messages.batches` cover the project: `create` to submit, `retrieve` to check progress, `results` to read the summaries, and `cancel` to stop a batch submitted by mistake.